A development sandbox that can contact package registries and code hosts, and nothing else, takes one call in Claude Managed Agents (beta). Combine `limited` networking with `allow_package_managers`, give the cloud environment a descriptive name no other environment uses, and pass both to the Python SDK's `client.beta.environments.create`:

```python
environment = client.beta.environments.create(
    name="python-dev",
    config={
        "type": "cloud",
        "networking": {"type": "limited", "allow_package_managers": True},
    },
)
```

The new environment's identifier is available as `environment.id`. If the agent must also reach further hosts, add them to `allowed_hosts`.